Marcus is writing his first set of company-wide Claude Code rules for a game studio. Some engineers work in the terminal, some in JetBrains, and the technical artists prefer Claude Desktop. Example files he has seen put the same settings under two different names, and he needs to pick one.

In a Claude apps gateway managed policy in `gateway.yaml`, Claude Code settings sit in a block under either `code` or `cli`. The contents are identical, and the key determines where they are enforced. `cli`, the legacy key, reaches the terminal, the VS Code and JetBrains extensions, and the Agent SDK. `code`, the recommended key, reaches those same places and can also cover Claude Desktop's Code tab.

Marcus chooses `code` for the artists' sake. It requires Claude Code v2.1.296 or later on the gateway server, and covering the Code tab also takes a `desktop` key in the policy and setup on users' machines.